The base URL and API key options of Anthropic's standard SDK client are spelled differently in each language. Setting them to `https://bedrock-mantle.{region}.api.aws/anthropic` and a bearer token points the client at Claude in Amazon Bedrock (`bedrock-mantle`), with bearer-token authentication only.

| Language | Standard client | Base URL option | Key option |
| --- | --- | --- | --- |
| TypeScript | `Anthropic` | `baseURL` | `apiKey` |
| Go | `anthropic.NewClient()` | `option.WithBaseURL()` | `option.WithAPIKey()` |
| Java | `AnthropicOkHttpClient.builder()` | `.baseUrl()` | `.apiKey()` |
| C# | `AnthropicClient` | `BaseUrl` | `ApiKey` |
| PHP | `Anthropic\Client` | `baseUrl` | `apiKey` |
| Ruby | `Anthropic::Client` | `base_url` | `api_key` |
| Rust | `Client::builder()` | `.base_url()` | `.api_key()` |